**Q: I'm new to compliance work and a bit puzzled. If a lawyer decides whether we comment on a proposed rule anyway, what is the point of the `comments` skill in claude-for-legal's regulatory-legal plugin?**

The skill addresses a different risk from the decision itself. An NPRM, or notice of proposed rulemaking, has a comment deadline. The skill's stated purpose accepts that filing or not filing is an attorney call, and then identifies the danger: "the deadline disappearing without a logged decision is the risk."

So the `comments` skill in Anthropic's claude-for-legal repository does two jobs around that call. It surfaces the comment periods that are open, and it records whichever decision the attorney reaches, so that a window doesn't close with nothing logged.